Five jobs in an Etsy seller's holiday cycle each have a matching skill in one Claude marketplace plugin. Knowing what to prepare for is covered by seasonal-calendar, finding holiday keywords by season-keywords, planning and applying tags by season-tag-plan, timing tag changes for a chosen day by schedule-season-change, and swapping tags back after the holiday by after-season-cleanup. All five skills come with Seasonal Planner for Etsy.